A non-empty `initial_events` array on a Claude Managed Agents session create request starts the agent loop within that same call. The session is created directly in the `running` status and never passes through `idle` on the way there. As a result, client code that watches for an `idle -> running` transition as its sign that work has begun will wait forever. The reliable check is the `status` field on the create response.